# Choosing between the remote and local Microsoft 365 connectors for Claude Desktop on 3P

Claude Desktop on 3P can reach Microsoft 365 through a remote connector or a local connector. The remote connector is a service that Anthropic hosts, and it gives Claude access to an organization's Outlook, OneDrive, SharePoint, and Teams data. Three questions help an administrator decide whether to use it.

**May Microsoft 365 traffic pass through Anthropic?** With the remote connector, data in transit crosses Anthropic's infrastructure, which is based in the United States. Anthropic does not collect or store the data that transits the server. An organization that wants all Microsoft 365 traffic to stay between the user's device and Microsoft should choose the local connector.

**Does the organization follow HIPAA compliance?** If it does, the local connector is the one to use, because the hosted Microsoft 365 server has not been evaluated for HIPAA compliance.

**Which inference provider receives the conversation?** Whatever Claude reads from Microsoft 365 becomes part of the conversation, and the conversation goes to the organization's inference provider. Anthropic's business associate agreement (BAA) does not cover Claude Desktop on two providers:

- Claude Platform on AWS
- Claude Models on Google Cloud (Anthropic managed)

The exclusion holds even with HIPAA readiness enabled. Protected health information (PHI) must be kept out of sessions that use either provider.

| Situation | Action |
| - | - |
| All Microsoft 365 traffic must stay between the device and Microsoft | Use the local connector |
| The organization follows HIPAA compliance | Use the local connector |
| Sessions use Claude Platform on AWS or Claude Models on Google Cloud (Anthropic managed) | Keep PHI out of those sessions |